Even after the last dynamic workflow run finishes, a Claude Managed Agents (beta) job is not yet done. The agent takes a turn on the run's ending notice and can start another run during that turn. (A run ended by the session being archived or terminated gets no notice and no turn.) A client therefore keeps reading until an `end_turn` idle comes with no run open or the session terminates. On `workflow_run.status_ended` it merely removes that run's ID from its set and logs `event.result.type`.